Polling in Claude Managed Agents means calling the paginated event list of a session:

```
GET /v1/sessions/{id}/events
```

Two query parameters control the pagination. `limit` defaults to 1000, and `page` selects the page. The call is an ordinary paginated GET, so the response comes back immediately. It is not a long-poll, the pattern in which a server holds a request open until it has something new to return.